**I'm tired of approving every call to my GitHub MCP server in Claude Managed Agents. How do I let the server judge them?**

Declare the MCP server in the agent's `mcp_servers`, then add an `mcp_toolset` entry to `tools` that names it and sets the `auto` permission policy:

```json
{
  "name": "Ops Agent",
  "model": "claude-opus-5-6",
  "mcp_servers": [{ "type": "url", "name": "github", "url": "https://mcp.example.com/github" }],
  "tools": [
    {
      "type": "mcp_toolset",
      "mcp_server_name": "github",
      "default_config": { "permission_policy": { "type": "auto" } }
    }
  ]
}
```

MCP toolsets default to `always_ask`, which is why calls pause now. Under `auto`, each call is evaluated and then run, denied or paused. The trade-off is that calls to a third-party service can run with no one reviewing them.